An analyst at an investment fund holds a list of patent numbers from a company he is evaluating. He does not need to discover anything new. He wants to pull specific records and read them, and he is checking which functions of a patent connector in Claude fetch documents.

The DeepIP connector for Claude lists ten retrieval and lookup tools:

```
getChunk
getDocumentMetadata
getFileHistory
getFileHistoryDocument
getGermanCaseLaw
getPatentDetails
getPriorArt
getPriorArtDocument
getPtabDecision
lookupDocumentsByNumber
```

DeepIP is an AI patent intelligence platform. Its Claude marketplace listing says the connector lets Claude retrieve patent details and look up file histories from the USPTO (the US patent office) and cited prior art, and that it covers German federal case law and decisions of the PTAB, that office's Patent Trial and Appeal Board. These ten tools accompany seven search tools, and all of them are read-only retrieval that requires signing in with a DeepIP account.